Two comparator bugs accounted for every divergence reported in one early test run, and the port itself caused none of them. The first bug concerned whitespace handling; in the second, `JSON.stringify` turned `NaN`/`-Infinity` into `null`. From this the Claude Code Migration Kit draws its advice for Step 6 (Match behavior): a referee failing everything is usually the broken part, so it should be debugged before its verdicts on the migrated code are believed.